Typed text and pasted text are not covered when an organization blocks Microsoft Purview labels for Claude's Office add-ins. A user of Claude for Excel, PowerPoint, Word, or Outlook who retypes figures from a blocked workbook, or pastes them somewhere else, has moved them beyond the block. Admins should count this as a known gap in sensitivity label blocking, the Enterprise plan feature that keeps Claude away from labeled documents and email for members signed in with their Claude organization account.